Code that calls Claude through Amazon Bedrock (`bedrock-runtime`) and gets a 400 error after adding `cache_control` at the top level of the request has hit a platform limit. Moving the marker onto specific content blocks, as explicit cache breakpoints, is the way to cache prompts there. The rejected top-level form is automatic prompt caching, which every other platform offers.